Felix, a bootcamp graduate in his first job, has an empty editor open and a vague plan for a Claude Code shortcut that "helps with migrations". He doesn't know what to settle first or where the file belongs.

The first two steps of the slash command workflow in the command-development skill, from Anthropic's plugin-dev toolkit, answer both questions. Designing the command comes first and has three parts: define its purpose and scope, determine the required arguments, and identify the tools it needs.

Creating the file comes second. Felix chooses an appropriate location, creates a `.md` file named after the command, and writes a basic prompt in it. The skill lists three locations: `.claude/commands/` for project commands shared with a team, `~/.claude/commands/` for personal ones, and `plugin-name/commands/` for commands that belong to a plugin.